**My Claude Agent SDK agent seems to be following permission rules I set up for the Claude Code CLI. I thought SDK agents started from a blank slate?**

They don't. With default options, a Claude Agent SDK agent loads the same user, project and local settings files that the Claude Code CLI loads. Those files, `.claude/settings.json` being one example, hold permission rules, hooks and other Claude Code configuration, so rules that you wrote there for the CLI reach your agent too. To change which of them load, list the sources you want in `settingSources` (TypeScript) or `setting_sources` (Python) on the options object.